A code-review bot routes quick checks to `claude-haiku-4-5-20251001` and large pull requests to `claude-opus-5-6`. Before replacing a hand-written timing logger, its developer wants to confirm that standard request traces are available for both models and for any he might switch to.

OpenTelemetry tracing on Claude Platform, which records Claude requests for viewing in an existing observability platform, supports both. These are the supported models:

- **Fable:** `claude-fable-5-2`, `claude-fable-5-1`, `claude-fable-5`
- **Mythos:** `claude-mythos-5-2`, `claude-mythos-5-1`, `claude-mythos-5`, `claude-mythos-preview`
- **Opus:** `claude-opus-5-6`, `claude-opus-5-5`, `claude-opus-5`, `claude-opus-4-8`, `claude-opus-4-7`, `claude-opus-4-6`, `claude-opus-4-5-20251101`
- **Sonnet:** `claude-sonnet-5-6`, `claude-sonnet-5-5`, `claude-sonnet-5`, `claude-sonnet-4-6`
- **Haiku:** `claude-haiku-5-5`, `claude-haiku-4-5-20251001`

He can compare each model ID in his routing table against these twenty, then set up SDK tracing in code, API tracing in the Claude Console or with the Admin API, or both.